**Making a leaver's copy of a secret useless (Claude Enterprise)**

Removing an employee from a Claude Enterprise organization does nothing to a secret they may have saved elsewhere, since any copy still authenticates. To shut that door, the old credential has to be deleted, and deletion comes last. First issue new keys, next point each integration at them, and after that delete the originals. This sequence applies to every Admin API key that the departing person created.